**Response of List Service Account Workspace Members**

List Service Account Workspace Members, the beta Claude API endpoint at `GET /v1/organizations/workspaces/{workspace_id}/service_accounts`, returns an object with two fields. `data` is an array of `BetaServiceAccountWorkspaceMember` objects, which describe the service accounts' memberships in the workspace. `next_page` is a string or null: an opaque cursor for the next page, or null if no results remain.